An agency can fund its Claude for Government organizations (groups of users sharing seats and policies) in two ways: put several of them on one shared pool of credits and seats, or give each its own. The thing being shared or separated is the billing account. Under either arrangement, the number of billing accounts linked to any given organization is exactly one.